**Splitting request faults from server faults in Rust**

A Rust service calling the Claude API may route all 4xx responses one way and all 5xx responses another. The SDK supports that without listing statuses: add `if error.is_client_error()` to a `CallError::Api(error)` arm for the 4xx range, and `if error.is_server_error()` for the 5xx range, which takes in 500, 504 and 529. The first matching arm wins, so a single-status arm such as `CallError::Api(error) if error.kind() == ApiErrorKind::RateLimit` must precede the range arm. Where no `ApiErrorKind` variant exists for the status you need, read it from `error.status()`.